Hard problems dominate the eval for a protein-assay troubleshooting agent, and its developer wants to preview how a search for a cheaper Claude API setup might unfold.

The model × effort walk tests cells (a model tier at an effort level) against a pre-registered quality floor. Replayed on a measured frontier-hard eval, it ran like this:

1. The entry cell, the highest cost-plausible new-generation tier at low effort, fails the floor.
2. The same tier at medium effort passes by one point, inside run-to-run noise, so it gets a second run before becoming the incumbent, the configuration to beat on cost.
3. The walk steps down to the mid tier's low cell.
4. On a fail there, it would step right to the mid tier's medium cell, which cost less than the incumbent but failed badly.
5. It stops, leaving the pricier mid-tier high cell unrun.

The agent's own eval may take a different path.